**Auto-retry and the stream-stall hint in Claude Code**

Auto-retry in Claude Code was improved in version 2.1.181 (June 17, 2026): an API connection that dropped mid-thinking was retried automatically, where it had previously produced "Connection closed while thinking". The stream-stall hint, the message shown when the API goes quiet, changed in version 2.1.185 (June 20, 2026). Its text became "Waiting for API response · will retry in …", and its trigger moved from 10 seconds of silence to 20.